**Mounting two codebases side by side (Managed Agents, Ruby)**

Having `/workspace/frontend` and `/workspace/backend` both available in one Claude Managed Agents session takes two entries of type `"github_repository"` in the session's `resources` array. The first points at `https://github.com/org/frontend` and the second at `https://github.com/org/backend`. The token is specified per entry, so `authorization_token` appears in both hashes, even when the value is the same, as it is in this Ruby code.

```ruby
token = "ghp_your_github_token"

session = client.beta.sessions.create(
  agent: agent.id,
  environment_id: environment.id,
  async_tools: {type: "enabled"},
  vault_ids: [vault.id],
  resources: [
    {type: "github_repository", url: "https://github.com/org/frontend",
     mount_path: "/workspace/frontend", authorization_token: token},
    {type: "github_repository", url: "https://github.com/org/backend",
     mount_path: "/workspace/backend", authorization_token: token}
  ]
)
```